Bare JSON, with no markdown formatting or code fences around it, is what Anthropic's batch content moderation prompt asks Claude to send back. That request matches how the Python example treats the Claude API response: it looks through `response.content` for the first block whose `type` is `"text"` and passes the block's text, unmodified, to the parser.

```python
text_block = next(block for block in response.content if block.type == "text")
assessment = json.loads(text_block.text)
return assessment
```

The function doing the parsing is `json.loads`.